**Does deleting a chat clean up its cloud sessions too?**

*Our Claude Enterprise users have chats in the unified Claude experience that continue in sessions in the cloud. I assume the Compliance API's Delete chat wipes out the whole chain of sessions. Correct?*

Only the first level goes. For a chat in the unified Claude experience, Delete chat removes the chat and also the sessions in the cloud that were started for that chat. If one of those sessions started further sessions, they are left in place.

Suppose session A was started for the chat, and session A then started session B. Deleting the chat deletes A, and B is not deleted by that call.